A chemistry lab's plotting assistant, an agent on the Claude API, is tested with three candidate system prompts. All three score zero on the cases that ask for a 3D surface chart. The run logs show the same import error each time: the charting package was never installed in the test sandbox.

An eval case that every variant fails because a package is missing measures the environment, not the system under test. These zeros say nothing about which prompt is better.

The developer checks that the environment supplies what each task requires: dependencies, fixtures such as the sample data files, and reachable services. One distinction needs care. If a case withholds a package on purpose, to test how the agent copes, that is a deliberate obstacle and stays. An accidental gap gets fixed and the case rerun.